`general_note` is one value of the `reading_basis` field on the intake form contract in the claude-for-manufacturing plugin. It marks a spec whose tolerance comes from the drawing's general tolerance note, applied to a particular feature. The contract states of this case, "That is reading, not inferring". One condition comes with it: the entry's `source_ref`, which records where the value came from, has to cite the note as well as the feature.